**`--bare` is opt-in for now**

Claude Code's `--bare` flag, which gives roughly 10× faster startup for non-interactive runs like `claude -p`, must currently be requested by adding it to the command. Without it, `claude -p` and the TypeScript and Python SDKs search for local `CLAUDE.md` files, settings and MCPs. The Claude Code team describes that default as a design oversight from when the SDK was first built, and says a future version will flip the default to `--bare`.